**Activity type for the start of an organization bulk deletion?**

Use `org_bulk_delete_initiated`. In the compliance activity feed at `GET /v1/compliance/activities`, this type comes back as an `OrgBulkDeleteInitiated` object and records that organization bulk deletion was initiated. What it marks is the start of the deletion.

Besides `type`, the record has an `actor` and the optional fields `id`, `created_at`, `organization_id` and `organization_uuid`, with the last two also nullable. A request limited to this type looks like this:

```
GET /v1/compliance/activities?activity_types[]=org_bulk_delete_initiated
```

Results are paginated, so continue requesting pages until `has_more` is `false`.